Elena, an Admin on a Claude Enterprise plan, is writing an announcement that invites staff to describe their most valuable recent work with Claude in an upcoming in-product questionnaire. She wants to include any warning about what the free-text boxes shouldn't contain.

The feature is Claude surveys, and it carries one explicit caution about content. Regulated customers, including HIPAA customers, should not put regulated data, such as protected health information (PHI), into survey responses. The warning matters for written answers, since three of the four default questions take text and responses go to the organization's admins. If Elena's organization is a regulated customer, her announcement should tell staff to leave such data out of their answers.

Surveys are in beta for Enterprise plans, and organizations using customer-managed encryption keys (CMEK) can't use them during the beta.